A data analyst named Priya hears from a colleague that the reporting plugin they both use in Claude Code has a newer version. She wants it today, and if it still doesn't suit her, she plans to turn it off or remove it.

All three actions sit in the plugin's details menu. In a Claude Code session, Priya runs `/plugin`, presses **Tab** to reach the **Installed** tab, selects the plugin, and presses **Enter**. The menu offers:

* **Disable plugin** or **Enable plugin**
* **Update now**
* **Uninstall**

She chooses **Update now** to get the new version. Later she can return to the same menu and pick **Disable plugin** to switch it off or **Uninstall** to remove it. One exception applies: a plugin at **Managed** scope, which her organization installed through managed settings, can't be enabled, disabled, or uninstalled on this tab.